**Is it safe to treat null `role_ids` as an empty list?**

*In code review I saw a teammate coerce a Claude Enterprise group's `role_ids` to `[]` whenever it's `null`. Harmless tidying?*

That change hides a real distinction. In Admin API group responses, `[]` says that the group has no custom roles attached. `null` says that role data was temporarily unavailable during that read, so it tells you nothing about which roles the group has. With the coercion in place, a group that does have roles can be recorded as having none. The correct handling is to retry the request when `role_ids` is `null`, and to conclude that a group has no roles only after a read returns `[]`.